**Two drafts of a long prompt, and I want to know how many Claude tokens draft B adds over draft A. How many calls does that take?**

Two, plus a subtraction. The Claude API's `count_tokens` endpoint is stateless, so it keeps nothing from one request to compare with the next. Count each draft in its own call and take the difference. In the Python SDK:

```python
from anthropic import Anthropic

client = Anthropic()
def count(text: str) -> int:
    return client.messages.count_tokens(
        model="claude-opus-5-6",
        messages=[{"role": "user", "content": text}],
    ).input_tokens

before = "Draft A text"
after = "Draft B text, with additions"
print(count(after) - count(before))
```

A positive result means the later draft is larger. Both calls should use the model ID you run inference on, because counts are model-specific.